TaskOutputTool was introduced in Claude Code 2.0.64 on December 10, 2025, as a single unified tool. It took the place of two earlier tools, AgentOutputTool and BashOutputTool, which that release unshipped. The same version also let agents and bash commands run asynchronously and send messages to wake up the main agent.